`github_repository` entries can be repeated within one Claude Managed Agents (beta) session. Each entry in `resources` mounts one GitHub repository and states its own `url`, `mount_path` and `authorization_token`, even when the token value is the same across entries. This array, written for the Anthropic PHP SDK, mounts two repositories under `/workspace`:

```php
$resources = [
    [
        'type' => 'github_repository',
        'url' => 'https://github.com/org/frontend',
        'mount_path' => '/workspace/frontend',
        'authorization_token' => 'ghp_your_github_token',
    ],
    [
        'type' => 'github_repository',
        'url' => 'https://github.com/org/backend',
        'mount_path' => '/workspace/backend',
        'authorization_token' => 'ghp_your_github_token',
    ],
];
```